# How to Save a Managed Agent's Output Files to Disk in TypeScript

Use this procedure once a Claude Managed Agents session has produced files and you want local copies. It relies on the beta Files API in the TypeScript SDK, and it assumes a `client` (an `Anthropic` instance) and a `session` object.

1. **Check where the agent wrote.** The retrievable outputs are the files placed in `/mnt/session/outputs/` while the session ran.
2. **Make a local folder** named after the session ID.
3. **List the session's files.** Call `client.beta.files.list` with `scope_id` set to the session ID and `betas` set to `["managed-agents-2026-04-01"]`, then loop over `data`.
4. **Download each downloadable entry.** `client.beta.files.download` takes the file ID. Read the response with `arrayBuffer()`, wrap the result in a `Buffer`, and write it with `fs.writeFileSync`.
5. **Name the local copy after the file ID.** The `filename` field is untrusted, so it must never become a path. Printing it in a log line is fine.

```typescript
import fs from "fs";

const outDir = `session_files/${session.id}`;
fs.mkdirSync(outDir, { recursive: true });

const files = await client.beta.files.list({
  scope_id: session.id,
  betas: ["managed-agents-2026-04-01"],
});
for (const f of files.data) {
  if (!f.downloadable) continue;
  const resp = await client.beta.files.download(f.id);
  const buffer = Buffer.from(await resp.arrayBuffer());
  const outPath = `${outDir}/${f.id}`;
  fs.writeFileSync(outPath, buffer);
  console.log(`Saved ${f.filename} to ${outPath}`);
}
```

Timing matters if this code runs the moment the event stream reports `session.status_idle`. Output files need roughly 1-3 seconds of indexing before `files.list` shows them, so an empty result at that point calls for one or two more attempts.